Developers who want to use Claude on AWS infrastructure can find examples and solutions at https://github.com/aws-samples/anthropic-on-aws, a repository known as Anthropic on AWS. A collection of AWS code samples at https://github.com/aws-samples/, called AWS Samples, can be adapted for Claude, with the caveat that some may need changes to work optimally with it. Both links appear under Additional Resources in the README of the Claude Cookbooks.